The `/vendor-ai-review` skill of the ai-governance-legal plugin (anthropics/claude-for-legal) permits Claude to replace a whole clause in a vendor contract under one condition only: the counterparty's version is so far from the team's position that surgical edits would be harder to read than a fresh draft. The transmittal that accompanies the redline must then disclose the replacement. The skill's sample wording is: "We've replaced §8.2 rather than marking it up because the changes were extensive. Happy to walk you through the delta."